A code reviewer at a piano-tuning network is about to approve hand-written AWS role definitions on the strength of a comment that says "Anthropic's test passed." The roles let Anthropic reach an Amazon S3 bucket for customer-owned storage, part of Enterprise Frontier Safeguards (EFS, in beta), and a teammate built them with the **Your own tooling** option of the Claude Console's **Connect storage** dialog.

The comment refers to **Test setup**, which has Anthropic check the setup and list anything to fix. That test doesn't read the permissions or the trust policy of any IAM role, so a pass doesn't show that these match the CloudFormation template. The reviewer has to open the template beside the definitions and compare both parts for all seven roles. In a trust policy, the external ID should be the only value that was set differently.